Calls to Claude in Amazon Bedrock made through an IAM Identity Center sign-in rely on credentials, which are keys that identify you to AWS and last only a short time. The AWS CLI obtains them after you complete a sign-in in your browser. After they expire, you repeat that browser sign-in. Whether it's the first time or a renewal, the command to run is the same:

```bash
aws sso login
```